**Q: Minimum config for a memory in the Anthropic Terraform provider?**

Three arguments are required on `anthropic_beta_memory`: `content` (the text), `memory_store_id` (the store that holds it) and `path` (where it sits in that store). Two more, `betas` and `precondition`, are optional. The provider's documented example uses only the required three:

```terraform
resource "anthropic_beta_memory" "example_beta_memory" {
  memory_store_id = anthropic_beta_memory_store.example_beta_memory_store.id
  content         = "Re-run a failed job once before you investigate; a second failure is not a flake."
  path            = "/runbooks/flaky-jobs.md"
}
```

Here `memory_store_id` is not a hard-coded string. It references the `id` of an `anthropic_beta_memory_store` resource named `example_beta_memory_store`. The provider is in public beta, so breaking changes may require configuration updates.